**Pull request subscriptions in Claude Tag**

A pull request subscription in Claude Tag makes Claude follow a GitHub pull request and post updates in a Slack thread. Authorship makes no difference: the subscription behaves identically for a pull request a person opened and for one Claude opened, so Claude can track its own draft. The thread receives CI results and review activity as posts. As a result, the only reason left to open GitHub is to review the finished change. The repository has to be one an admin granted to the channel.